**Recognizing a `-32020` response from an MCP server**

Suppose a client sends a request whose `Mcp-Name` header says `foo` while the body says `bar`. A Model Context Protocol (MCP) server on version 2026-07-28 rejects it with this JSON-RPC error response:

```json
{
  "jsonrpc": "2.0",
  "id": 1,
  "error": {
    "code": -32020,
    "message": "Header mismatch: Mcp-Name header value 'foo' does not match body value 'bar'"
  }
}
```

The `id` appears here but is optional, whereas `jsonrpc: "2.0"` and an `error` with code `-32020` are required. A response of this form is a `HeaderMismatchError`.